`ClaudeProjectID`, `ProjectID`, `ProjectName`, `TimeBucketWidth`, `Amount`, `Usage` and `Cost` are the C# and Go SDK names for the fields used in Analytics API project reports, which rely on beta grouping for Claude Enterprise organizations. Java and PHP spell several of them differently:

| API field | C#, Go | Java | PHP |
| --- | --- | --- | --- |
| `claude_project_id` | `ClaudeProjectID` | `claudeProjectId` | `claudeProjectID` |
| `project_id` | `ProjectID` | `projectId` | `projectID` |
| `project_name` | `ProjectName` | `projectName` | `projectName` |
| `time_bucket_width` | `TimeBucketWidth` | `timeBucketWidth` | `timeBucketWidth` |